**Which Zoom permission lets an app view the current user's team chat messages, and what comes with it?**

That is `chat_message:read`, one of Zoom's classic OAuth scopes (named permissions, each tied to a set of APIs). The Zoom plugin for Claude describes it in its `classic-scopes.md` reference as "View current user's team chat messages" and lists eight associated APIs:

- Get a message
- Get a forwarded message
- Retrieve a thread
- List user's chat messages
- List a user's chat sessions
- List reminders
- List bookmarks
- List scheduled messages

All eight APIs get, retrieve or list data. The scope applies to the current user's messages, and viewing all users' messages falls under a separate scope, `chat_message:read:admin`.